# Forum answer: "My stored token is rejected as not a valid cursor"

**Question.** I save `next_page` from the Claude Compliance API in a fixed-width database column and resume later. The local session messages endpoint now answers 400 with `The page parameter is not a valid cursor for this request.` Has it expired?

**Answer.** That text signals a cursor the endpoint cannot accept for this request, and expiry has its own wording. Both paginated endpoints for local sessions (sessions that run on users' machines), the list and the messages endpoint, return this `invalid_request_error` for a `page` value they cannot decode. Your column may have truncated the token. Other triggers are a token altered after storage, one issued by a different endpoint, and one issued under a different parent organization. Compare the stored string with the original, then send the untouched `next_page` to the endpoint and session it came from.

Had the cursor expired, you would see `The page cursor has expired. Restart the walk without a page parameter; results will reflect the current retention boundary.` The status and type are identical, but the fix is to omit `page` and begin from the first page.

If the same column serves other jobs, expect other wording for the same damage:

- Organizations, users, roles, role permissions, groups, group members, projects and project attachments also take an opaque `page` token, passed along until `has_more` is `false`. A malformed one gets a 400 `invalid_request_error` whose message is specific to the endpoint.
- Chat and chat message endpoints use `after_id` and `before_id`. An undecodable value gets a message naming the parameter, such as `Invalid pagination cursor for 'after_id'`. Take those values from the previous page's `first_id` or `last_id`, and do not assemble them from object IDs.